An employee who wants Claude to keep working with folders and applications on their own computer can still do so after chat and Cowork merge into unified Claude in Claude Enterprise. Two things are required. The employee's organization has to allow that local access, and the access goes through the Claude desktop app.